Test requests free of sensitive data are all a workspace should carry until two things have happened: new objects have appeared in your bucket, and 10 more minutes have passed. The delay exists because the change reaches Anthropic's servers at different moments, and Sealed Safety Data could land in Anthropic-managed storage during that time. On Claude Platform, an existing workspace on Legacy Zero Data Retention (ZDR) that gets its first bucket is the exception, since retention stays no higher than on Legacy ZDR until the switch applies. This rule covers customer-owned storage in Enterprise Frontier Safeguards (EFS), which is in beta.